**Q: My prompt is supposed to produce valid JSON under a certain length. Do I need a second AI call just to check that?**

No. Both checks suit a code grader, which is custom code that evaluates a model's output programmatically during prompt evaluation. As Claude Academy's course on Claude with Google Cloud's Vertex AI explains, a code grader can implement any programmatic check you can think of. Common uses include:

- Checking output length
- Verifying that the output does or doesn't contain certain words
- Validating syntax for JSON, Python or regex
- Computing readability scores to ensure an appropriate reading level

Your length limit matches the first item, and your JSON requirement matches the third. A grader built on another AI model is the better fit for qualities such as helpfulness or completeness.